**Optional fields in a transparency log leaf**

An optional field, such as `user_profile_id` in leaf version `0x02`, enters a leaf of the Access Transparency transparency log only when the served event has it as a string. The empty string counts, and the value enters unchanged. If the event omits the field or serves `null`, the leaf has no such key, so an optional field is never `null` in a leaf. A verifier rejects a served event with any other JSON value there. The log is in beta and is read through the Claude Compliance API; a leaf is its record of one event.